**Q: We have a frontend repo and a backend repo. Can I tag Claude in one and have it push matching changes to both?**

No. Claude Code Action (`anthropics/claude-code-action`) cannot work across multiple repositories. Claude's GitHub app token is sandboxed to the current repository, so it cannot push to any other one. If Claude is invoked in the frontend repository, it cannot push commits to the backend repository.

Reading is a partial exception. Claude can read public repositories, but that access is conditional: you must configure the action with tools to do so.